**Staging has been writing to our EFS bucket for weeks. Now prod is attached to the same bucket. Can the usual "new objects arrived" check clear prod for launch?**

No. The arrival check for Enterprise Frontier Safeguards (EFS, in beta) customer-owned storage normally means sending test requests and watching for fresh objects in your bucket. That works as proof only when no other workspace is already sending data there. Because your staging workspace already feeds the bucket, new objects don't show that the storage change for the production workspace has taken effect.

In this shared-bucket case, ask your Anthropic account team before you send real traffic to the newly attached workspace. Until then, limit it to test requests with no sensitive data.